Writing a pixel into a locked 24bpp Bitmap requires the right byte order and the right address. In the Video SDK Windows guide of the partner-built Zoom plugin, blue goes to `pixel[0]`, green to `pixel[1]` and red to `pixel[2]`, matching the bitmap's BGR format, with every channel held between 0 and 255. The address moves three bytes per column and one stride per row:

```cpp
unsigned char* pixel = rgbPtr + y * stride + x * 3;
```

The guide warns that the stride may include padding, so the value comes from the `Stride` property of `BitmapData`.